**Governing MCP servers in Claude Desktop on 3P**

To block Model Context Protocol (MCP) servers that come from users' and repositories' Claude Code files, an administrator of Claude Desktop on 3P (third-party deployments) uses `strictPluginOnlyCustomization`. Plugin MCP servers are allowed through `allowedPluginMcpServers` and blocked through `deniedPluginMcpServers`. Local MCP servers are permitted by `isLocalDevMcpEnabled`, and managed MCP servers are configured with `managedMcpServers`. Each of these keys is filed under Connectors and has the badge showing that it works with an Admin Console deployment too.